**Verifying the Claude Tag Snowflake connector**

The Claude Tag Snowflake connector can be verified with a single message. In a channel where the connector is on, start a new thread and send:

```text
@Claude what can you access from this channel?
```

Claude replies with a list of what it can access from that channel, and Snowflake appears in the list once the connector is live.